### `eager_input_streaming`: two spellings in Python

`eager_input_streaming` makes a tool's input stream while Claude generates it. The Claude API's Python SDK accepts it in two forms, depending on how the tool is declared. Tools for the beta tool runner take it as a decorator argument, `@beta_tool(eager_input_streaming=True)`. In a manual streaming loop, each user-defined tool definition carries it as a key:

```python
tool = {
    "name": "write_file",
    "description": "Write text to a file at the given path",
    "eager_input_streaming": True,
    "input_schema": {
        "type": "object",
        "properties": {
            "path": {"type": "string"},
            "contents": {"type": "string"},
        },
        "required": ["path", "contents"],
    },
}
```

With the setting on, the server no longer validates the input.